At a translation agency, Mei keeps a Go script that sends short texts to Claude. She had planned to keep a text file of model names typed out by hand and paste one into the code when needed, and she worries about a typo slipping in.

The Anthropic SDK for Go lets her choose the model with a constant from the `anthropic` package instead. One such constant is `anthropic.ModelClaudeOpus5_6`. It is assigned to the `Model` field of `anthropic.MessageNewParams`, the struct that describes a request to the Claude API:

```go
message, err := client.Messages.New(context.TODO(), anthropic.MessageNewParams{
	MaxTokens: 1024,
	Messages: []anthropic.MessageParam{
		anthropic.NewUserMessage(anthropic.NewTextBlock("Translate 'good morning' into French.")),
	},
	Model: anthropic.ModelClaudeOpus5_6,
})
```

In this snippet, `client` was created earlier with `anthropic.NewClient`, and the package is imported from `github.com/anthropics/anthropic-sdk-go/v2`.